`running` can remain the status of a Claude Managed Agents session with async tools (beta, header `managed-agents-2026-04-01`) even after the stream delivers a `session.error` event. This is expected as long as scripts are open. Many errors stop the agent without ending its scripts, and those open scripts explain the status. Interrupt the agent to end them.